The operations head of a tutoring business has been asked two things by the founder: how fee collections have been moving lately, and why matching transactions takes the team so long. The business accepts fees through Razorpay, and she wants to know whether an AI tool claims to help with either.

The Razorpay plugin for Claude makes claims on both points. According to its listing in the Claude marketplace, the plugin transforms Claude into an "intelligent merchant dashboard that retrieves real-time business insights". The listing names two benefits for merchants: understanding payment trends, and reconciling transactions "faster, with less friction". These are the listing's own descriptions of the plugin. The means it describes is conversation: the merchant accesses Razorpay data directly from Claude and asks about payments, orders, refunds and settlements in natural language.